**Q: We've set up a new workspace and I'd like to get it onto one of our telemetry destinations through the Claude API. I assume it's a POST with both the destination's ID and the workspace's ID right in the URL path. Have I got that right?**

Yes, that's correct. The operation is called Add a Telemetry Destination Workspace, and it belongs to the Claude API's beta organization endpoints. It uses POST, and both identifiers go in the path:

```
POST /v1/organizations/telemetry_destinations/{destination_id}/workspaces/{workspace_id}
```

Here `{destination_id}` is the telemetry destination and `{workspace_id}` is the workspace you are adding. Each call adds one workspace to that destination's workspace list. To check the result, `GET /v1/organizations/telemetry_destinations/{destination_id}/workspaces` lists the destination's workspaces with the newest entry first.